**Q: We have Zocks hooked up to Claude for Financial Advisors. I assume the portfolio review can use it as the record of what a client holds?**

It can't. The `portfolio-rebalance-review` skill treats a meeting-intelligence tool such as Zocks as a sentiment and context source, never a portfolio book of record. When such a tool is connected, Claude pulls its AI results or insights for the household and checks the potential changes against the client's stated risk tolerance, life events and the IPS (investment policy statement) on file. A mismatch is flagged inline against the specific change it bears on, not in a general blurb at the top. One example is a risky change set against an explicitly stated low risk tolerance.